Update a Telemetry Destination, a beta Claude API endpoint for editing an organization's OpenTelemetry export target, accepts six body parameters: `display_name`, `endpoint_url`, `headers`, `state`, `traces` and `workspaces`. A request must send at least one field. Fields that are left out keep their stored values, with one exception: the registered headers are removed when the endpoint's hostname or port changes.